Everyone on a call should be okay with being transcribed, and Anthropic asks users to confirm this ahead of time. The check applies at two points: before adding Claude to a Google Meet call, and before turning on auto-join. Anthropic gave this guidance on November 12, 2026, when it announced the beta of Claude Meetings, its feature for having Claude take meeting notes.